A startup founder who watches spending closely does long planning sessions in Claude Code with the `opusplan` model setting. After an update, those sessions seem to cost a little more, even though his prompts have not changed.

One possible reason is compaction, the step in which Claude Code automatically condenses a long conversation. Claude Code 2.1.326 changed automatic compaction in plan mode to use the model that is answering him. With `opusplan`, the changelog gives Opus as the example of that model.

Anthropic's note for the release says this can cost more. When he looks at the cost of a plan-mode session that ran long enough to compact automatically, he should count that step as work done by the model he was talking to.